Ten minutes and one month are the two timeframes that Anthropic's employment-legal plugin gives new users for their practice profile, the configuration created during setup. About the first, the claim is that ten minutes of setup produces a profile that works. About the second, the claim is that after a month of use the profile reads as though the user had written it. Both are the plugin's own statements, made in the closing note of its `cold-start-interview` skill in the claude-for-legal GitHub repository.